An absent routing table does not mean that a part has no operations. The consolidated dataset contract of the claude-for-manufacturing plugin rules out that reading: when the workbook lacks `routings`, the hours ladder (the ranked bases for an hours figure) begins at closed-job actuals or a lower rung, and the output identifies the absent tab. Rung 2 disappears from the ladder when `operation_actuals` is the tab that is absent, and the gap is again reported by name. The skill that works down this ladder is `quote-build`.